**`allowed_callers` on bash and code execution tools**

`allowed_callers` is an optional array field on the bash and code execution tool definitions in the beta Claude Messages API. Its elements come from a set of four strings: `"direct"`, `"code_execution_20250825"`, `"code_execution_20260120"` and `"code_execution_20260521"`. Although `code_execution_20250522` is a valid code execution tool `type`, it is not a permitted value inside this array.

```json
{
  "type": "bash_20250124",
  "name": "bash",
  "allowed_callers": ["direct", "code_execution_20260120"]
}
```